**Design note: moving self-hosted Claude Managed Agents to a gateway with its own model IDs**

*Situation.* Our server calls our cloud account directly today. We want calls to go through a model gateway that we run, which accepts Claude API requests but uses its own model IDs.

*Current mapping.* We rely on `inference.model_id_overrides`, which handles a cloud account whose model ID differs from the one that the server sends. It maps the Claude API ID to the account's ID for the same model, as required, because requests are built for the model that the agent names.

*Decision.* A gateway with its own IDs calls for `provider: gateway` and the `anthropic-messages` format, with the IDs listed in `model_map`:

```yaml
inference:
  provider: gateway
  gateway:
    url: "https://llm-gateway.example.com/v1/messages"
    format: anthropic-messages
    model_map:
      claude-opus-5-6: "corp-claude-opus"
      claude-sonnet-5: "corp-claude-sonnet"
  credentials:
    supplier: env
    env: { var: LLM_GATEWAY_KEY }
    send_as: { header: x-api-key }
```

In this format, `url` is the entire address of the Messages route and carries no `{model}` placeholder.

*Gateway work before the restart.* The gateway forwards the whole `anthropic-beta` header and the `thinking.block_binding` field in Claude API requests, so that models can hold on to earlier thinking. It relays streamed replies as they come in, because long replies can otherwise fail. It inserts no more than one `cache_control` breakpoint.

*Earlier thinking.* We set `inference.thinking_binding` to `true` only after verifying that the header and the field are both forwarded. Enabling it without that forwarding can cause turns to fail.